**Q: Can Claude, through the Mitratech Legal plugin, dig up a matter for me and tell me what's waiting for my sign-off?**

Yes to both, according to the plugin's Claude marketplace listing. Mitratech Legal connects Claude to Mitratech TeamConnect, and the listing says Claude can find and summarize matters, contacts and other TeamConnect records. It also says Claude can list the approval requests that are waiting on you. In practice, you could ask Claude to locate a particular matter and summarize it, do the same for a contact, and then ask which approval requests are currently pending for you in TeamConnect.